**In what order should I bootstrap a self-hosted Claude Managed Agents server: agents first or settings first?**

*Writing the runbook. My plan was to create all the agents and then enable features as errors show up.*

Reverse it: set up the features that your application uses before you create its agents. Five features are off after installation and need a server setting: MCP servers, Git repositories, web tools, environment variable credentials, and the Files API.

Until the matching setting is in place, you can't:

- save an agent that names an MCP server
- create a session with a `github_repository` resource
- create an `environment_variable` credential

Waiting for errors also misses a case. Agents with the default toolset run without web tools until those are set up, and no error appears.